Priya maintains six repositories on her laptop. She wants her commit-helper add-on in all of them, but a second, experimental add-on should follow her into just one project and stay out of her teammates' way.

Claude Code plugins handle this through install scopes, and each scope records the plugin in its own settings file. For the commit helper, Priya picks user scope. The plugin is then enabled for her in every project on that machine, and its entry goes in `enabledPlugins` in `~/.claude/settings.json`. For the experiment, she picks local scope, which enables the plugin for her in that repository only and writes the entry to `.claude/settings.local.json`.

From her shell, where user scope is the default:

```bash
claude plugin install commit-commands@claude-plugins-official
claude plugin install formatter@your-org --scope local
```

She runs the second command inside the repository where she wants the experiment.